A dog groomer keeps all her appointments in a niche booking program. She looks through the tools that Claude links to and doesn't spot it, yet her whole week depends on that program.

The Claude for Small Business plugin includes a skill named `build-connector` for this gap. Its job is to get Claude talking to a tool that nobody built an official connector for, a connector being the link between Claude and an outside tool. The skill follows an order. It works out what the system is, then checks the Claude connector directory first for an existing connector. When there isn't one, it links the tool through Zapier. The groomer thus ends up on the Zapier route after the directory check comes back empty.